**Keeping the stream loop free while a slow tool runs**

If a client's event loop executes a long custom tool inline, it stops reading the Claude Managed Agents stream until that tool finishes. Moving slow work off the loop and into the background avoids this. Doing so comes with a duty: several calls may be in progress simultaneously, so shared resources need protection. Both practices belong to clients of sessions created with async tools (`async_tools={"type": "enabled"}`).